Linking forward in a paged FHIR search makes sense only when more results exist, and linking back only when the starting index `_offset` is above 0. The forward offset is the current one plus the page size, `_offset + _count`, and the backward offset is `max(0, _offset - _count)`, which never drops below 0. A link to the current page is unconditional. The Python example in the pagination reference of the `fhir-developer` skill (Anthropic's Claude for Healthcare plugin) applies these rules to `next`, `previous` and `self`.

```python
links = [{"relation": "self", "url": f"{base_url}?{params}&_offset={_offset}"}]
if _offset > 0:
    prev_offset = max(0, _offset - _count)
    links.append({"relation": "previous", "url": f"{base_url}?{params}&_offset={prev_offset}"})
if has_more:
    links.append({"relation": "next", "url": f"{base_url}?{params}&_offset={_offset + _count}"})
```